**Scope of `inferenceCredentialHelper`**

In Claude Desktop on 3P, `inferenceCredentialHelper` points to an executable that prints a token, and that token serves the inference connection only. The key does nothing for MCP servers. When an MCP server is deployed through `managedMcpServers`, its credentials are configured separately with the `headersHelper` key, which is set per server.